**"So far, 60 of 100 files scanned" can stay**

Text like this doesn't need editing out when a scan's earlier update is merged with its newer result. The situation arises with async tools on the Claude Messages API after the application drops a Claude response and the last `user` message holds a progress update. The same leniency doesn't extend to the block that first marked the call as running, which gives way to the final result with nothing merged in. The difference is that a progress update is a late result, and the API tells Claude a late result's `status`.